Last month a museum's audio-guide team retired the machine identity that drafted exhibit captions with Claude. Now a new hire can't find it in any listing and assumes it was erased. He has also written a guard that checks whether something is already retired before retiring it again.

Both reactions misread how the Claude Admin API treats Workload Identity Federation (WIF) resources: service accounts (non-human identities), federation issuers (registered OIDC identity providers) and federation rules (which bind an issuer to a service account). Archiving any of them is a soft delete. List results simply hide archived entries by default, and passing `include_archived=true` on the list request brings them into view.

The guard is unnecessary because archiving is idempotent, so a second archive call on the same resource succeeds. One condition remains: an issuer or service account returns `400` on archive while a live rule references it.